How quickly teams took up Claude Code, Anthropic's agentic coding tool, is the subject of the quotation that closes the Ramp example in Anthropic's October 28, 2025 debugging article, "Fix software bugs faster with Claude." It reads, "When we discovered Claude Code, our teams immediately recognized its potential and integrated it into our workflows." The article attributes the statement to Austin Ray, whose title it gives as Senior Software Engineer.